Three people run Claude Enterprise for a chain of hotels: the Primary Owner, Aiko, and two Owners. They want to go through their security settings as a group. One setting differs from Anthropic's advice on purpose, and they want that decision written down where all three can find it.

The security center supports this kind of joint review. It is a page in Organization settings, in beta for Claude Enterprise since November 5, 2026. Owners and the Primary Owner can work through a review together with attestations, recording each control's state and accepting risks in one place. A control is one of the security settings that the page lists. Aiko and her colleagues go through the controls and record the state of each. For the setting that they're keeping at a value other than the recommended one, they accept the risk on the same page.